**How long can I count on Claude Sonnet 5? I'm planning next year's roadmap and need a date.**

The date to write down is June 30, 2027. Retirement of Claude Sonnet 5 will come no sooner than that day, so treat it as the earliest possible retirement date. The model was released on June 30, 2026, and its status is Active (legacy): you can still use it, but it is no longer the current Sonnet model. That role belongs to Claude Sonnet 5.6, and Anthropic suggests considering a migration to it. A migration guide describes what changes when moving from Claude Sonnet 5 to Claude Sonnet 5.6, which can help you size that roadmap item.